**Q: So here's my plan: I've got a pile of long generations to run with Claude Models on Google Cloud (Google managed), and I figured I'd push them through a batch prediction job, then use Resumable Messages to pick up any that get cut off. Will that work?**

It won't, because Google Cloud batch prediction jobs sit outside resumption in both directions. Resumable Messages, a beta feature, relies on a resumption token that a response returns and a later request sends back to continue the turn. A request inside a batch prediction job is never given such a token, so a cut-off result leaves you none to resume with. A batch request also can't send a token, which rules out starting a turn elsewhere and finishing it inside the job.

For turns that you need to resume with a token on this platform, make the requests outside a batch prediction job.